**What exactly is a subagent in Claude Code, and why would I want one on a big repo?**

A subagent is a separate, isolated Claude instance that has its own context window. It receives a task, carries it out, and hands only the final result back to the parent. Anthropic's May 14, 2026 article "How Claude Code works in large codebases" describes its value as splitting exploration from editing. According to that article, once the harness (the setup of CLAUDE.md files, hooks, skills, plugins and MCP servers around the model) is in place, some teams start a read-only subagent that maps a subsystem and records what it finds in a file. The main agent then makes its edits with the full picture.